While porting a Claude moderation script for a software package registry's comment threads, a reviewer suggests tidying the Python so that every field of Claude's JSON reply is read with square brackets. That change would break on harmless comments.

In Anthropic's moderation prompts, `explanation` is optional. The yes/no function `moderate_message` requests it only for a violation, and the scoring function `assess_risk_level` requests it only when the risk level is greater than 0. Both therefore read it with `.get`, which yields `None` for an absent key. The verdict fields are requested in every reply, so they are indexed directly:

```python
# moderate_message
contains_violation = assessment["violation"]
explanation = assessment.get("explanation") if contains_violation else None

# assess_risk_level
risk_level = assessment["risk_level"]
explanation = assessment.get("explanation")
```

Here `assessment` is the dictionary that `json.loads` builds from Claude's text reply. The registry's script keeps the two access styles as they are.